The live OAuth app, meaning the one that your live server uses, is the app involved when you test sign-up from your connector on claude.ai and request Anthropic's review. Your test app isn't used at this stage. Sign-up from your connector is the Signing in with Claude (beta) feature that offers **Continue with Claude** to people adding a connector. Set it up and check the result on your test server first. Then deploy the changes to the authorization server that your listing uses, and run the claude.ai test.